# Decision guide: updating Claude Code plugins by hand

Claude Code offers several update actions for plugins, and they cover different ground. Here a marketplace is the catalog that a plugin was installed from, and its listing is the list of plugins it offers. Choose by what you want updated.

**One specific plugin, right now.** During a session, open the plugin on the **Installed** tab in `/plugin` and select **Update now**. From your shell, the equivalent is:

```bash
claude plugin update <plugin>@<marketplace>
```

**Everything installed from one marketplace.** Run `/plugin`, go to the **Marketplaces** tab, select the marketplace, and choose **Update marketplace**. This action refreshes the listing, updates the plugins you installed from that marketplace, and reports any plugin it left for you to update yourself.

**A plugin that Update marketplace left behind.** Two kinds aren't updated that way: a plugin with a `command` source, and a plugin whose marketplace entry sets a `headersHelper` command. Update these individually, from the plugin's view on the **Installed** tab or with `claude plugin update <plugin>@<marketplace>`.

**Fresh listings only.** In your shell, `claude plugin marketplace update` with no name refreshes the listing of every marketplace. Your installed plugins stay at their current versions.

**Every plugin from every marketplace.** No Claude Code command does this in one step. Work through the marketplaces one by one with **Update marketplace**.

**New versions that auto-update already downloaded.** When Claude Code has updated plugins on disk automatically, run `/reload-plugins` to load them in the running session. Without that command, they load by the next start of Claude Code.